When a work service such as Gmail or Slack refuses to connect from a personal Claude account, with a message that the corporate identity belongs to an Enterprise, the fix is to switch to the organization's Claude account and connect it there. People without an account in that organization need to ask their admin for access. The block comes from the Claude Enterprise setting "Restrict verified-domain connectors to your enterprise."